A developer building a tool for appliance repair technicians sends a long service manual followed by a short question that differs on every call. She wants the reusable part of the prompt to end exactly after the manual, and she does not want the system choosing that spot for her.

Prompt caching in the Claude Messages API offers explicit cache breakpoints for this. A breakpoint marks where the cached prompt prefix ends, and she sets one by placing `cache_control` directly on an individual content block, here the block holding the manual. The cached prefix then runs up to and including that block. The alternative, automatic caching, uses one top-level `cache_control` field and applies the breakpoint to the last cacheable block. Explicit breakpoints are the choice when fine-grained control over exactly what gets cached is needed.